**Moving tool definition and execution off your own server**

When a developer integrates Claude with an external service, some server has to define the tools and some server has to run them. That burden does not have to stay on the developer's own server, because specialized servers can handle definition and execution alike. This shift of responsibility is what the Model Context Protocol (MCP) architecture provides, and the servers that accept the work are known as MCP servers.